# How to send an assistant turn back after a mid-stream fallback (Python)

Server-side fallback lets the Claude API hand a refused request to another model. It is in beta (`server-side-fallback-2026-07-01`) on the Claude API and Claude Models on Google Cloud (Anthropic managed). A `fallback` content block marks each handover. When the refusal arrives partway through a stream, earlier blocks sit before the last `fallback` block, and some must be removed before the turn is resent. In no other situation do the edits matter.

1. Find the last `fallback` block and keep everything after it.
2. Leave every `fallback` block in its original place, and keep all `text`.
3. Before the last marker, drop `thinking`, `redacted_thinking` and `connector_text`. The last of these carries the text that some responses have between tool calls.
4. Also drop earlier `tool_use` blocks, and send no `tool_result` for them.
5. Keep an earlier `server_tool_use` block along with its result, or drop it if no result exists.

```python
DROP = {"tool_use", "thinking", "redacted_thinking", "connector_text"}

def prepare_turn(content, has_result):
    """content: block dicts. has_result: your own check on a server_tool_use block."""
    marks = [i for i, b in enumerate(content) if b["type"] == "fallback"]
    if not marks:
        return content
    last = marks[-1]
    kept = []
    for block in content[:last]:
        if block["type"] in DROP:
            continue
        if block["type"] == "server_tool_use" and not has_result(block):
            continue
        kept.append(block)
    return kept + content[last:]
```

Send the next request with a `server-side-fallback` beta. The API accepts a `fallback` block only under that beta, including on a request that has no `fallbacks` field. If the request enables Resumable Messages, different rules decide which blocks stay in `content`.